Some clients of a window-cleaning company book monthly and others once a year, so the office manager cannot tell who has drifted away. The example report for the review-reputation skill in Anthropic's small-business plugin measures each customer against their own rhythm, defined as that customer's median gap between jobs. Annual customers therefore do not appear as quiet. Its quiet-customers table for the sample business Okonkwo Mechanical is ranked by lifetime spend:

| Customer | Normal | Current gap | Lifetime | Note |
|---|---|---|---|---|
| Dana R. | 3 months | 7 months | USD 9,140 | Left the Jul 12 one-star |
| M. Alvarez | 6 weeks | 5 months | USD 4,300 | Last job was a reschedule |
| Bellhaven Apts | 4 months | 9 months | USD 3,880 | No complaint on file |

Each row shows normal rhythm, current gap, lifetime spend and a note.